Appending system content at the start of each session created from a deployment works only with text in the Anthropic Terraform provider. The words are nested twice under the same name: a block must have a `text` object, which in turn has a `text` string. Blocks of this kind are listed in `content` under `initial_events.system_message` of the `anthropic_beta_deployment` resource.

```terraform
system_message = {
  content = [{ text = { text = "Keep summaries short." } }]
}
```